One cluster update covers three needs for AKS pods that will call the Claude API through Entra Workload Identity. It switches on the cluster's OIDC issuer, enables workload identity, and brings in the mutating webhook named `azure-workload-identity`, which you would deploy yourself only on a cluster that is not AKS.

```bash
az aks update --resource-group <RESOURCE_GROUP> --name <CLUSTER_NAME> \
  --enable-oidc-issuer --enable-workload-identity
```

Next, save the issuer URL, because the managed identity's federated credential will refer to it:

```bash
AKS_OIDC_ISSUER=$(az aks show --resource-group <RESOURCE_GROUP> --name <CLUSTER_NAME> \
  --query oidcIssuerProfile.issuerUrl -o tsv)
```